**Q: What happened when someone ran the Claude Code Migration Kit without its settings file in place?**

That happened in Run 2 of the kit's own test runs, the C → Rust port of the tinyexpr expression parser on 2026-06-11. According to RUN-NOTES.md in Anthropic's `anthropics/code-migration-kit-with-claude-code` repository, `.claude/settings.json` was never installed, and nothing checked whether it existed. The guardrails were therefore silently absent for the entire run. It was one of 13 findings that Run 2 produced about the kit itself, all of which the notes say have since been fixed. Prompts 03 and 04 now verify that the file is present and refuse to fan out work to parallel agents without it.